*From an experienced auditor:* I had network access down as a mid-level risk for Agent Skills, alongside file paths. Which items really belong in that tier?

**Answer:** Move network access up, because it is High concern. The enterprise risk tier assessment for Agent Skills rates exactly two indicators as Medium.

One is filesystem access scope. Look for paths outside the Skill directory, broad glob patterns, and path traversal with `../`, since these might reach data the Skill wasn't meant to touch.

The other is tool calls, meaning instructions that direct Claude to use bash, file operations, or other tools. For those, review which operations are actually performed. The remaining five indicators, network access among them, are all High.